Every Model Context Protocol (MCP) request declares a protocol revision, and SEP-2663 already specifies extension behavior per revision, so the protocol had a ready-made moment at which behavior may change. Implementers needed one, because SEP-2133 allowed official extensions to change at any time and demanded a new identifier for each breaking change. Tying changes in Stable extensions to new core protocol revisions was the answer adopted in SEP-3392, "Extension Lifecycle", a Final proposal created on 2026-09-25.